**How do I see my company's footprint the way an attacker would?**

Query an internet-wide scan index for your own IP ranges and domains. These indexes are publicly searchable, and Anthropic's guidance "Preparing your security program for AI-accelerated offense" says that the results show you what an attacker's reconnaissance sees. For cloud assets, native inventory tools already exist: AWS Config, Azure Resource Graph and GCP Asset Inventory. In Anthropic's words, "the work is in querying them." Both checks support its recommendation to keep a current inventory of every internet-facing host, service and API endpoint.